**What stops working when EFS goes on? Need a quick list for a change ticket.**

A Claude Platform workspace refuses some features once Enterprise Frontier Safeguards (EFS) is on. For the ticket:

- **New Claude Managed Agents sessions:** refused.
- **Existing Managed Agents sessions:** they stop accepting new messages.
- **New batches:** refused if your organization has Legacy Zero Data Retention (ZDR). Without Legacy ZDR they aren't refused on that ground, but Anthropic stores their prompts and responses outside your bucket.

New Managed Agents sessions are one example of the refused features, so don't present this list as exhaustive. These effects apply whether you turn on EFS for a new workspace or an existing one.